An engineer at a travel-booking site has two Amazon S3 buckets connected to the Claude Console. To keep things tidy, she picks one for the workspace's safety data and the other for its transcripts. The save goes through, yet she is unsure the transcripts will arrive.

Her doubt is justified. With Enterprise Frontier Safeguards (EFS), a beta program whose customer-owned storage puts workspace data in your own bucket, a successful save doesn't guarantee delivery when the two choices differ. A bucket other than the one holding Sealed Safety Data might never receive Transcripts and Safety Cases.

On Claude Platform, the fix happens on the workspace's Data retention page at https://platform.claude.com/data-controls/retention. When that page shows **Safety Case and Transcript storage**, she selects one bucket there and the identical bucket under **Sealed Safety Data storage**. The bucket must be one that can receive Transcripts and Safety Cases.